`tool_result` blocks must be the only content of your reply while a server tool such as web search is waiting in the Claude Messages API. Anything added after them ends Claude's turn before the server tool has run, and the request fails with a 400 `invalid_request_error`. Hold new input until a response's `stop_reason` is neither `tool_use` nor `pause_turn`, then add it as a new user message in the same `messages` list. In the Python SDK:

```python
if response.stop_reason not in ("tool_use", "pause_turn"):
    messages.append({"role": "assistant", "content": response.content})
    messages.append({"role": "user", "content": "Now summarize the article"})
```